**What MCP tasks are good for**

Tasks, in the Model Context Protocol (MCP) Tasks extension, are durable state machines that a client polls in order to retrieve a request's result later. SEP-2663 (created 2026-04-27) names two kinds of work they are useful for representing: expensive computations and batch processing requests. It also says that tasks map naturally onto external job APIs. SEP-2663 is a Final proposal kept as a historical record, and the current MCP specification governs actual requirements.